A private-practice product lawyer wants to spend an hour on his general approach to launch reviews, with no particular client's file in play. His assistant is still pointed at yesterday's engagement. Anthropic's claude-for-legal product-legal plugin calls each engagement a matter, and its matter-workspace skill has a subcommand that detaches from whichever one is active:

```
/product-legal:matter-workspace none
```

The skill tells Claude to edit the practice-level CLAUDE.md, the file that holds the practice profile, so that `Active matter:` is set to `none — practice-level context only`, and to confirm with the user. That line is the single source of truth for which matter is active, so changing it is enough to work at practice level only. To pick an engagement up again, he runs `/product-legal:matter-workspace switch <slug>`, where the slug is the matter's short name.